**Q: Message threads in Anthropic's Python SDK: which version do I need?**

You need 2.2.0 or later. Version 2.2.0 of the Anthropic Python SDK (anthropic-sdk-python), released on 2026-10-23, added support for message threads. It arrived two days after 2.0.0, so thread support belongs to the 2.x line, and a project on 1.17.0 has to cross the 2.0.0 breaking change (support for API version 2026-10-21) to reach it. Threads received further work afterward: version 2.25.0, released on 2026-12-22, added the ability to resume a turn from its token.